The Snagajob plugin for Claude searches for hourly and part-time jobs near the user. A search can be made by job title, by location or by industry. Results can be filtered on three things: location, industry and job type. The listings that the user browses come from employers that are actively hiring nearby.